# Checklist: letting a Claude Tag channel work on a github.com repository

A Claude Tag channel session can run in a Claude Code self-hosted environment (public beta on Team and Enterprise plans) when an Owner has routed that scope to the environment. Suppose the runner clones a github.com repository without trouble, yet Claude can't add the repository to the channel's session. The runner's git credentials aren't what decides this. The channel needs access in its own right, and that access is configured on GitHub and in your Claude organization.

Work through these items in order:

- [ ] **App installation.** The Claude GitHub App (https://github.com/apps/claude) is installed on the GitHub organization or account that owns the repository, and the installation includes that repository.
- [ ] **Organization link.** The GitHub organization is linked to your Claude organization. The person who links it must be an Owner of the Claude organization and must also own the GitHub organization.
- [ ] **Repository grant.** The repository is granted to the channel, by a Claude organization Owner or by someone holding the Claude Tag Admin permission.
- [ ] **Fresh thread.** You started a new thread in the channel and named the repository in its first message.

If Claude still can't add the repository, check the GitHub link and the repository grant again.

One more item matters if Claude should open pull requests from the session. On a runner that uses Anthropic-managed git, where Anthropic serves the session's git, Claude Code v2.1.287 or later can provide a built-in `gh` that supports `gh api`. It is provided only when the GitHub CLI is absent, because a `gh` on the `PATH` that Claude Code starts with takes its place. Omit the GitHub CLI from the runner image when you want the built-in one.